**How to prepare for verifying the Access Transparency transparency log**

The transparency log (beta) is an append-only, signed record of an organization's Access Transparency events, read through the Compliance API. Anthropic maintains one for each eligible customer's organization once Access Transparency is enabled. A verifier checks the log against checkpoints, which are signed statements committing to every entry so far. Gather the following before writing one.

1. **Get a key.** You need a Compliance Access Key that has the `read:compliance_activities` scope. If you already read the Activity Feed, you have the right key and scope. The log has no permission of its own, so a key able to read your organization's feed, whether issued for the organization or for its parent, can read the entire log, down to the event fields in entry bundles (the files of leaf bytes).

2. **Confirm the request basics.** The Compliance API must be enabled for your organization. Each request carries the key in `x-api-key` and also sends `anthropic-version`, like any other Compliance API call.

3. **Copy your organization UUID from the Claude Console.** It is on the Organization page at `platform.claude.com/settings/organization`. Build the log's origin string yourself as `axt.anthropic.com/<organization UUID>`. The Activity Feed serves the same value as `organization_uuid`, but this identifier is what makes a checkpoint yours, so neither it nor the origin should come from the API under verification.

4. **Set up durable storage.** Keep the most recent checkpoint you verified. Without it you learn only that the log is consistent today, and with it you learn that the log has stayed consistent ever since you began watching.

5. **Schedule the job.** Verify once a day at minimum. An hourly schedule is also reasonable.